One Claude Platform report can't be split by project or project tag while also being split or narrowed by RBAC group. The Usage and Cost Analytics API (beta, `analytics-usage-cost-2026-08-24`) rejects this pair with a `400` error:

```
group_by[]=claude_project_id
group_by[]=rbac_group_id
```

Swapping the second line for a filter fails too. The conflicting names are the dimension `rbac_group_id` and the filter `rbac_group_ids`, which Go writes as `RBACGroupIDs`, C# as `RbacGroupIds`, PHP as `rbacGroupIDs`, Java as `rbacGroupIds` and cURL as `rbac_group_ids[]`.